**Troubleshooting: the Python Agent SDK fails to start, goes quiet, or loses a subagent**

**`Argument list too long` on Linux, before any API request.** The SDK places a string `system_prompt` on the argv of the Claude Code CLI subprocess, so operating system command-line limits apply. Linux refuses a single argument longer than roughly 128 KB at process spawn. Windows caps the entire command line at roughly 32 KB, so a smaller prompt fails there. Move the text to disk and use the `SystemPromptFile` shape, which the SDK translates to the CLI's `--system-prompt-file` flag. Both `type` and `path` are required:

```python
from claude_agent_sdk import ClaudeAgentOptions

options = ClaudeAgentOptions(
    system_prompt={"type": "file", "path": "prompts/reviewer.txt"},
)
```

**Your host ends sessions that a gateway is still holding open.** A gateway behind `ANTHROPIC_BASE_URL` may keep a response open with keep-alive pings. While Claude Code's stream watchdog (the timer that aborts a request whose body stops streaming) waits out such a response, a host with `include_partial_messages` set keeps receiving `StreamEvent` messages for `ping` frames. Count them as signs of life instead of timing the session out on silence. If the frames dry up 5 minutes after the last real stream event, check the version, because Claude Code behaved that way before v2.1.257.

**A background subagent's task is marked failed with a partial result.** This matches what the subagent stall watchdog does. Its timer, set by `CLAUDE_ASYNC_AGENT_STALL_TIMEOUT_MS`, starts over on every stream event. When it expires, Claude Code aborts the subagent and tells the parent about the stall. For a background subagent it additionally marks the task failed and attaches whatever partial result exists.